**A later command ran before the one I hadn't approved yet. How?**

*Claude Managed Agents cloud environment, async tools. I figured a pending confirmation would block everything behind it.*

A call that waits for your confirmation doesn't hold the shell, so calls made after it can run first. That is the rule for async tools (beta, header `managed-agents-2026-04-01`) in a cloud environment.

A `bash` call that is actually running is different. All the scripts of a thread share that thread's shell, so the server can delay a new `bash` call until the running one ends, even when another script made the running call. If script A's build is in progress, script B's command can be held until the build finishes.